**Which headers does a conversation need after the advisor is retired from it?**

*My code sets beta headers based on what's in `tools`. No advisor tool means no advisor header. A colleague says that's wrong.*

Your colleague is right whenever the history still holds advisor results. On the Claude Messages API, the `advisor-tool-2026-03-01` header is what lets the API accept `advisor_tool_result` blocks in `messages`, so key the header on the history, not only on `tools`. In the Python SDK, keep `betas=["advisor-tool-2026-03-01"]` on those follow-up calls.

That header covers advisor result blocks only, not thinking blocks. Removing the tool invalidates thinking blocks already in the history, which can bring a 400 error if the executor model runs the prefix check. Handling that takes `thinking.block_binding.prefix_mismatch_behavior` set to `"drop_block"` and a separate beta header, `thinking-binding-controls-2026-08-01`.